# Questions and answers: credentials for self-hosted Claude Managed Agents

**How do I get access to self-hosted Claude Managed Agents?**
Ask your Anthropic account team. If your Claude Console organization already has access, sign in to the Claude Console and switch to that organization.

**What does the server authenticate with if I change nothing?**
The `inference.provider` setting, which picks the destination of model calls, defaults to `anthropic`. Calls go to the Claude API with `ANTHROPIC_API_KEY`. The alternatives are `bedrock`, `vertex`, `foundry`, and `gateway`.

**Where does the Amazon Bedrock credential come from?**
With `provider: bedrock` and a `region` such as `us-east-1` under `inference:`, the server uses the AWS SDK's default credential chain on its host. A task role or pod identity works, as does `AWS_PROFILE` or `AWS_ACCESS_KEY_ID` on a workstation.

**Which identity calls Claude Models on Google Cloud (Google managed)?**
The `vertex` provider relies on Google Application Default Credentials: either the file that `GOOGLE_APPLICATION_CREDENTIALS` points to, or a service account attached by Compute Engine, Cloud Run, or GKE. Grant it `roles/aiplatform.user` on the project, and enable `aiplatform.googleapis.com` and your Claude models there.

**Can Microsoft Foundry work without an API key?**
Yes, through Microsoft Entra ID. When `ANTHROPIC_FOUNDRY_API_KEY` is unset, the server gets a token for a managed identity, an Azure Kubernetes Service workload identity, or a service principal. A service principal is configured with `AZURE_TENANT_ID`, `AZURE_CLIENT_ID`, and `AZURE_CLIENT_SECRET`. The identity must hold an Azure role on the Foundry resource permitting calls to its model deployments.

**What does `gateway` use?**
It sends calls to a model gateway that you run, using a key or token that the gateway accepts.